**Anthropic's improved support-ticket prompt: what's actually in it?**

The improved ticket-classification prompt shown as an example on Anthropic's coding solutions page has four ingredients. It starts by assigning a role: "You are an AI assistant specialized in classifying customer support tickets." Each input placeholder is then wrapped in XML tags:

```
<category_list>
{{CATEGORY_LIST}}
</category_list>

<ticket_content>
{{TICKET_CONTENT}}
</ticket_content>
```

A list of steps follows: read and analyze the ticket carefully, consider how it relates to each available category, choose the most appropriate one, and give a detailed explanation of the reasoning process. Lastly, the prompt specifies a structure for the response, introduced with the line "Use the following structure for your response:".